A museum wants an AI worker that drafts audio-tour scripts for new exhibits. The Ruby developer on the project looks for one call that starts a conversation from nothing. Claude Managed Agents splits the job in two: a session needs an agent that already exists. In the Ruby SDK, `client.beta.agents.create` comes first, and the session then points at the result.

```ruby
agent = client.beta.agents.create(
  name: "Tour Script Writer",
  model: :"claude-opus-5-6",
  system_: "You write short audio-tour scripts.",
  tools: [{
    type: "agent_toolset_20260401",
    default_config: {permission_policy: {type: "auto"}},
    configs: [
      {name: "web_fetch", enabled: false},
      {name: "web_search", enabled: false}
    ]
  }]
)

session = client.beta.sessions.create(
  agent: agent.id,
  environment_id: environment.id,
  async_tools: {type: "enabled"},
  title: "Ceramics exhibit"
)
```

Here `environment` is the object returned earlier by `client.beta.environments.create`. The `agent` argument accepts the plain ID shown above or the typed hash `{type: "agent", id: agent.id, version: agent.version}`. In production, the agent is created once during setup and its ID is stored.